**An MCP App receives a file pointer instead of structured content**

If an MCP App (an app displayed with a Model Context Protocol tool call) stops rendering when tool results are large, look at what it was given. A pointer to a stored file, in place of structured content, leaves the app with nothing to hydrate from. In claude.ai and Claude Desktop this happens under two joint conditions: the tool result exceeds roughly 150,000 characters, and Claude's code execution sandbox is active. Claude has saved the result to the sandbox filesystem and skipped inline delivery.